Late on a Friday, the on-call developer for a library's catalog-cleanup agent reads an error from a per-session container. It mentions the environment key, and she is one line away from adding that key to the container's variables.

She shouldn't. In Claude Managed Agents self-hosted sandboxes (beta, header `managed-agents-2026-04-01`), a worker with neither a usable work item secret nor an environment key exits with this error and executes no tool calls. A worker too old to run on the secret alone fails identically. The message names the environment key, yet that key opens every session in the environment, and the agent's commands could read it.

Two checks address the real cause. First, the worker's version: at least `ant` CLI 1.32.0 (1.33.0 for memory stores), Python SDK 1.5.0, TypeScript SDK 0.125.0 or Go SDK 1.72.0. Second, whether the session's secret actually reaches the sandbox as `ANTHROPIC_WORK_SECRET`.